`standardwebhooks.WebhookVerificationError` is the exception that a Python webhook handler for Claude Managed Agents (beta) catches when a delivery fails signature verification. The handler verifies and parses each delivery with `client.beta.webhooks.unwrap()`, passing the decoded request body and the headers, and answers 401 if the error is raised. The `anthropic[webhooks]` extra installs the `standardwebhooks` package.

```python
try:
    event = client.beta.webhooks.unwrap(raw.decode(), headers=headers)
except standardwebhooks.WebhookVerificationError:
    return {"error": "signature verification failed"}, 401
```